**Why date formats do not change in Snowflake SQL API results**

Dates and timestamps in the `data[]` array of a Snowflake SQL API v2 response keep their raw encoding, such as `"18262"` for a date in days since epoch, even when an output-format setting is supplied. The snowflake-api skill in Anthropic's claude-tag-plugins repository gives the reason: only cast-to-string operations are affected by the session parameters `DATE_OUTPUT_FORMAT`, `TIME_OUTPUT_FORMAT` and `TIMESTAMP_*_OUTPUT_FORMAT`, whose values default to the account's settings.